Before his small company commits staff time to the Model Context Protocol (MCP), Henrik wants to know whether one large vendor could end up filling every leadership seat in the group that looks after the project's governance documents.

The MCP Governance Working Group guards against that with what its charter calls the org-diversity invariant: no more than 2 Leads may come from any single organisation. The charter goes beyond stating the rule and makes it a measure of performance. One of the group's six-month success criteria, dated by 2027 Q2 on the assumption of charter approval in November 2026, is that the invariant is maintained throughout the term. The cap is also enforced when a new Lead is selected. Henrik can check it against the Leadership table in the charter, which lists each Lead's organisation.